The above-level extension quality test is part of rule R7 in the social studies reference of Anthropic's `k12-lesson-differentiation` skill. Every extension written for the above tier must answer one question: "what new disciplinary thinking does this require that the at-level student isn't already doing?" Three kinds of extension are rejected: one that supplies more sources covering the same argument, one that only swaps notation or vocabulary, and one that is restatement.